A paralegal is about to add a contract helper written by a stranger, and he wants to know what it really tells the AI to do. A friendly description would not satisfy him. The Legal Builder Hub plugin, from Anthropic's claude-for-legal GitHub repository, has community skills read before they are installed: he sees the skill's raw `SKILL.md` file, not a summary, before he accepts.

The display is part of the install command:

```
/legal-builder-hub:skill-installer [skill]
```

The plugin's README gives the reason: "A summary is a convenience; a skill that does something dodgy has to do it in text the raw display will show." Installed community skills run with the user's access to client data, matter files and the team's playbook. Raw display is one of four layers of defense, and the README says none is sufficient on its own.